# Worked example: HTTP login to the MCP Registry from a Mac with Ed25519

Priya maintains an MCP server and runs the website at `example.com`. She wants to publish to the official MCP Registry, currently in preview, using HTTP authentication, in which a file hosted on her domain carries her public key. The work has three parts: generate the file, host it, and log in with the `mcp-publisher` CLI.

Her Apple Silicon Mac needs one fix first. The Ed25519 commands require OpenSSL 3.0 or later, and the system `openssl` binary on macOS is LibreSSL, whose `genpkey` has no Ed25519 support. She runs `brew install openssl@3` and then types `/opt/homebrew/opt/openssl@3/bin/openssl` wherever the commands below say `openssl`.

In her server project directory she creates the key pair and writes the file:

```bash
openssl genpkey -algorithm Ed25519 -out key.pem

PUBLIC_KEY="$(openssl pkey -in key.pem -pubout -outform DER | tail -c 32 | base64)"
echo "v=MCPv1; k=ed25519; p=${PUBLIC_KEY}" > mcp-registry-auth
```

Next she deploys `mcp-registry-auth` so that her site serves it at `/.well-known/mcp-registry-auth`. With the file live, she pulls the private key out of `key.pem` and logs in:

```bash
MY_DOMAIN="example.com"
PRIVATE_KEY="$(openssl pkey -in key.pem -noout -text | grep -A3 "priv:" | tail -n +2 | tr -d ' :\n')"
mcp-publisher login http --domain "${MY_DOMAIN}" --private-key "${PRIVATE_KEY}"
```

The extraction line is identical to the one used for an Ed25519 DNS login. Had Priya chosen an ECDSA P-384 key, she would have extracted it with an `openssl ec` pipeline and logged in with `mcp-publisher login http --algorithm ecdsap384 --domain "${MY_DOMAIN}" --private-key "${PRIVATE_KEY}"`.